# Memo to the backend group: defining agents outside Python

Our prototype used the Claude Agent SDK. The production services are in Go, C#, Java, PHP and Ruby, and they will use Claude Managed Agents (beta, header `managed-agents-2026-04-01`). These notes cover the agent definition and how its names are spelled. Anyone deploying on Amazon Bedrock should read Claude Managed Agents for Amazon Bedrock first, as parts of the migration guidance don't apply as written there.

**Creating the agent.** Go calls `client.Beta.Agents.New(...)`, C# calls `client.Beta.Agents.Create(...)`, and PHP calls `$client->beta->agents->create(...)`. Java shares `client.beta().agents().create(...)` with Rust. For scripts, use `ant beta:agents create` or `POST /v1/agents` with curl. The Python form is:

```python
agent = client.beta.agents.create(
    name="Task Runner",
    model="claude-opus-5-6",
    system="You are a concise task runner.",
    tools=[{"type": "agent_toolset_20260401"}],
)
```

**Instructions.** The prototype's `system_prompt` (`systemPrompt` in TypeScript) and its `CLAUDE.md` hierarchy collapse into that single `system` string. C# and Go write the field as `System`, and Ruby writes `system_`.

**Approvals.** `permission_mode` and `can_use_tool` give way to a per-tool `permission_policy`, spelled `permissionPolicy` in Java and PHP and `PermissionPolicy` in C# and Go. Its values are `always_allow`, `always_ask` and `auto`. A call that pauses for approval is answered with a `user.tool_confirmation` event, so each service needs code that sends one. With `auto` the server evaluates each call, and one it judges safe runs without reaching our client.

**MCP.** The prototype set up and authenticated servers together in `mcp_servers`. The agent definition now holds only the server declarations, and credentials are provided through a vault on the session.